**`Invalid token` (code `124`) in the Zoom Cobrowse SDK**

`Invalid token`, code `124`, is an error that a developer may see when working with the Zoom Cobrowse SDK. The Cobrowse authorization reference in the partner-built Zoom plugin says to validate the JWT claim names first when it appears. Cobrowse token validation is strict, and the expected names are exactly `user_id`, `app_key`, `role_type`, `user_name`, `iat` and `exp`.